Uploading, starting, spending and downloading are all outside the reach of one Claude Code plugin that works with DocuGen. Because that plugin only reads, its job is limited to reporting a user's credit along with the status and delivery facts of the user's documentation sessions. The plugin with this read-only restriction is Fibtec DocuGen, which appears in the Claude marketplace.